The night before investment committee, a principal at a growth fund is still turning scattered notes and data exports into a presentable write-up, fixing headings and tables as he goes.

Investment memo creation is one of the common uses of Claude for Financial Services. It creates comprehensive investment materials with data-driven insights and professional formatting, so both the substance and the layout of the memo are covered. The principal can draw on data from providers connected through Model Context Protocol (MCP) connectors, querying in natural language and receiving responses with source citations, as long as his fund holds valid licenses for those providers. An important caution applies to these memos: Claude for Financial Services is built for research and analysis, not investment advice. The memo supports the committee's discussion and shouldn't be treated as advice from the product.